For a museum audio guide's companion app, a developer wants a hover card on each claim that shows a short quote from the page behind it. He has been hunting for a switch to turn source references on.

With the web search tool on the Messages API there is nothing to enable: citations are always on. Cited `text` blocks carry a `citations` array, and each entry of type `web_search_result_location` includes:

- `url` and `title` of the cited source
- `cited_text`, up to 150 characters of the cited content
- `encrypted_index`, a reference that must be passed back in multi-turn conversations

```json
{
  "type": "web_search_result_location",
  "url": "https://en.wikipedia.org/wiki/Claude_Shannon",
  "title": "Claude Shannon - Wikipedia",
  "encrypted_index": "Eo8BCioIAhgBIiQyYjQ0OWJmZi1lNm..",
  "cited_text": "Claude Elwood Shannon (April 30, 1916 – February 24, 2001) was an American mathematician, electrical engineer, computer scientist, cryptographer and i..."
}
```

His `claude-opus-5-6` app can fill the card from `cited_text`, `title` and `url`. Web search in Claude Managed Agents differs: it comes without `citations`.